An equity research associate notices that a slide row labeled "EBITDA" holds numbers that the company's own report calls "Adjusted EBITDA." The growth percentages beside it also differ from what she gets on a calculator.

Both issues appear in the guidance for financial summary slides in `slide-templates.md`, the content mapping reference of the pitch-deck skill in the Pitch Agent plugin (Anthropic's anthropics/financial-services GitHub repository). It says metric definitions must match the source documents, and it names two pairs to watch: Revenue vs. Net Revenue, and EBITDA (earnings before interest, taxes, depreciation and amortization) vs. Adjusted EBITDA. It also says growth rates should be calculated consistently.

Two verification questions follow: whether calculated growth rates match the source documents or a manual calculation, and whether metric definitions are consistent with those documents. She relabels the row Adjusted EBITDA and recomputes every growth rate by one method.